# Glossary: terms for reducing hallucinations in Claude's outputs

**Hallucination.** Text from a language model that states something factually incorrect, or that conflicts with the context the model was given. Claude, like even the most advanced models, can sometimes produce such text, and the reliability of an AI-driven solution can suffer for it.

**Basic strategies.** The first of two groups in Anthropic's guide to reducing hallucinations. It has three members: letting Claude say "I don't know", grounding the response in direct quotes, and verifying with citations.

**Advanced techniques.** The second group in the same guide, with four members: chain-of-thought verification, best-of-N verification, iterative refinement and external knowledge restriction.

**External knowledge restriction.** An explicit instruction that limits Claude to the information in the documents you provide and rules out its general knowledge. A museum that wants answers drawn from its own catalog alone could write:

```text
Answer using only the information in these catalog entries.
Do not use your general knowledge.
```

**Iterative refinement.** Passing something Claude already wrote back to it as the input of a follow-up prompt, with a request to verify the earlier statements or expand on them. The second pass can catch inconsistencies and correct them. For example:

```text
Here is the summary you wrote earlier.
<summary>
{{SUMMARY}}
</summary>

Verify each statement in it.
```

**Telling the last two apart.** External knowledge restriction is wording inside a prompt and controls what Claude may draw on. Iterative refinement adds another prompt and works on output that already exists.

These techniques significantly reduce hallucinations without eliminating them, so critical information always needs validating.